Research preview tunnels are MCP tunnels in claude.ai whose page shows a **Beta** badge or **Beta token**, or has no **Connect tokens** section. The Claude Enterprise steps for correcting a wrong tunnel domain or ID work for them only on release 3.0.0 or later. If the install runs an earlier release, upgrade from research preview or contact your Anthropic account team.